Compare the two four-model lists for preserved thinking, the rules on which earlier reasoning Claude can reuse. Amazon Bedrock (not bedrock-runtime) and Microsoft Foundry (hosted on Azure) both include Claude Opus 5.5, Claude Sonnet 5.5, and Claude Haiku 5.5, and they differ in the fourth slot. Each fourth model is absent from the other list and from no other platform's list. The one that Amazon Bedrock lacks is Claude Sonnet 5.6, and the one that Azure-hosted Foundry lacks is Claude Fable 5.1.